**Q: I was told that editing a request in middleware breaks cloud signatures, so I should re-sign it myself. True for the Anthropic PHP SDK?**

That advice doesn't apply here. The Anthropic PHP SDK does its authentication work inside the innermost `$next`, the final step of the middleware chain that sends the request. At that point it refreshes access tokens and signs or authorizes requests to cloud platforms. Your middleware's edits come earlier, so the signature is computed on the request as you changed it.

```php
return $next($request->withHeader('x-trace-id', bin2hex(random_bytes(8))));
```

The header above is added first, and signing follows. A middleware that calls `$next` more than once, for a custom retry for example, gets the request signed again on each call.